You asked an agent to review the wrong module, and its Claude Managed Agents (beta) session is still running. How do you cut in with cURL? Reuse the URL that you sent the message to, `POST /v1/sessions/$SESSION_ID/events`, and change the event. No `content` or other field is needed, because the type alone says what you want. That type is `user.interrupt`.

```bash
HEADERS=(
  -H "Content-Type: application/json"
  -H "x-api-key: $ANTHROPIC_API_KEY"
  -H "anthropic-version: 2026-10-21"
  -H "anthropic-beta: managed-agents-2026-04-01"
)

curl -X POST https://api.anthropic.com/v1/sessions/$SESSION_ID/events \
  "${HEADERS[@]}" \
  -d '{
    "events": [
      { "type": "user.interrupt" }
    ]
  }'
```